Agents, sessions, environments, and deployments are Claude Managed Agents (beta) resources, and creating or updating any of them from sandbox code is a case where the Claude API restrictions on `limited` networking cloud sandboxes matter. The same goes for saving vault credentials with API calls and for redeeming a fallback credit from that code. These are examples, not the full set. Calls that the restrictions affect keep working when they are moved out of the sandbox.